**Archil EDGAR demo prerequisites**

The Archil EDGAR demo in anthropics/claude-quickstarts, which runs analyst agents on SEC filing data in Archil sandboxes, has local and Archil-side requirements. Locally it needs Python 3.10+ with the Archil SDK, `jq`, and version 2.0 or later of the `ant` CLI, logged in:

```sh
pip install -r requirements.txt
brew install anthropics/tap/ant
ant auth login
```

The Archil console at console.archil.com supplies the other three items: a disk, referred to by its `dsk-...` ID, an API key from the API keys page, and a Disk Token from the disk's page.